Claude for Education is one of Anthropic's commercial products. It sits in the same group as Claude for Work and the Anthropic API, and it is separate from Anthropic's consumer products, which include Claude Free, Claude Pro and Claude Max. A person's Claude for Education account is associated with the Claude for Education partnership that their university holds.